`tools`, in a Claude Managed Agents (beta) agent configuration, lists what the agent can use, and it combines three kinds: pre-built agent tools, MCP tools and custom tools. Two neighboring fields round out the agent's capabilities. `mcp_servers` names MCP servers that provide standardized third-party capabilities, and `skills` supplies domain-specific context with progressive disclosure. None of the three is a required field.